There are two ways to tell Anthropic's claude-for-legal privacy-legal plugin which feature needs a Privacy Impact Assessment. One is to point it at a product requirements document, so that answers to the intake questions can be drawn from it:

```
/privacy-legal:pia-generation
PRD: [Drive link]
```

The other is to pass the feature's name or a description as the argument:

```
/privacy-legal:pia-generation "Location sharing feature"
```

Both forms invoke the plugin's `pia-generation` skill.